Halfway through a market briefing, after running several server tools, the Claude model behind an analyst tool refuses. The app discards the partial text and asks a second model from the beginning, and the tool charges appear twice.

Fallback credit (beta, Claude Messages API, header `fallback-credit-2026-07-01`) returns a token with the refusal to make the retry cheaper. When server tools have already run and `fallback_has_prefill_claim` in `stop_details` is `true`, that token works only if the retry continues the partial response. Any retry that starts over can run those tools again and bill them again.

To continue, append the refused `content` as one assistant message at the end of `messages`. Leave out tool calls that have no result, then trim the trailing whitespace. Send this with `fallback_credit_token`. The fallback model picks up from that point, and the finished server tools don't rerun.